**Q: Two RNA-seq failures in nf-core: the STAR index step crashes, and strandedness isn't detected. Fixes?**

Both are covered in the RNA-seq part of the nextflow-development skill's troubleshooting reference, from the bio-research plugin in Anthropic's knowledge-work-plugins repository.

A failing STAR index has two fixes. You can increase memory to 64 GB, or you can provide an index that has already been built:

```bash
--max_memory '64.GB'
--star_index /path/to/star/
```

These are alternatives, so either one may be used. When strandedness detection fails, specify the value explicitly instead of relying on detection:

```bash
--strandedness reverse
```

The reference lists `forward`, `reverse` and `unstranded` as the common values, and `reverse` is the one in its example.